**When I add MCP tools to my agent's `tools` list, I figured I'd repeat the server URL there. Is that how Claude Managed Agents links the two?**

The link is made by name. In the Claude PHP SDK (beta Managed Agents, SDK 1.0.0+), the URL appears once, in `mcpServers:`. The `tools:` array then holds `Anthropic\Beta\Agents\BetaManagedAgentsMCPToolsetParams`, whose `mcpServerName` refers to the `name` you gave that server:

```php
use Anthropic\Beta\Agents\BetaManagedAgentsMCPToolsetParams;
use Anthropic\Beta\Agents\BetaManagedAgentsURLMCPServerParams;

$agent = $client->beta->agents->create(
    name: 'GitHub Assistant',
    model: 'claude-opus-5-6',
    mcpServers: [
        BetaManagedAgentsURLMCPServerParams::with(
            name: 'github',
            url: 'https://api.githubcopilot.com/mcp/',
        ),
    ],
    tools: [
        BetaManagedAgentsMCPToolsetParams::with(mcpServerName: 'github'),
    ],
);
```

Here `mcpServerName: 'github'` points at the server declared as `name: 'github'`.